A product manager named Aiko keeps a text file of links: pages she had Claude Code publish, plus pages her engineers sent her. The file is always out of date, and she can never tell which pages came from the session she has open.

Claude Code already keeps this inventory. The pages are artifacts, interactive web pages published from a session to claude.ai on Pro, Max, Ultra, Team, and Enterprise plans. Aiko types one command at the prompt:

```text
/artifacts
```

The list covers both groups she was tracking by hand: artifacts she owns and artifacts that other people have shared with her. Those belonging to the current session are at the top, under the heading **This session**, so the comparison page she published ten minutes ago appears ahead of her older work.